**How aliases and custom deployment names affect Claude for Outlook**

A gateway alias that omits the Anthropic model ID, or a Microsoft Foundry deployment with a non-default name, keeps Claude for Outlook from accepting a model even when it is Claude Opus 4.7 or later or Claude Sonnet 5 or later. The reason is that family and version are taken from the ID itself. On Foundry direct, or on an LLM gateway with the default `gateway_api_format: anthropic`, a connection that has no acceptable ID leaves the chat pane without its model menu.